**Decision guide: which Cafeteria connector capability fits the question**

The Cafeteria connector for Claude lets teams query Cafeteria's research on young consumers. It offers four routes to an answer, and the shape of the question decides which one applies.

**You have a topic and want to know which names come up most.** Ask for what is most mentioned. The connector ranks brands, products, people, shows and songs for the topic, and gives mention counts and unique-respondent counts. Age, gender and US state are available as filters.

**You already know which brands or topics you care about.** Ask for an analysis of those named brands or topics. The connector sets them side by side and supplies, for each one, mention counts, unique respondents, breakdowns by age, gender and state, and sample verbatim responses, which are answers in the respondents' own words.

**The slice of data you need is one that the other tools don't cover.** Use SQL, the query language for database tables. The connector can run read-only ClickHouse SQL against documented Cafeteria tables. Results are capped at 1,000 rows, so the question should be one that 1,000 rows or fewer can answer.

**The data doesn't cover the question.** In this case the connector can show an offer for a custom research table. Seeing the offer sends nothing. The request goes to the Cafeteria team only if you ask for it.

The last two routes address different gaps. SQL is for slices that the other tools miss, while the custom table offer is for questions that the data itself does not cover.